Order matters when a cloud account is linked to Anthropic first and Claude Platform on AWS, or Claude Models on Google Cloud (Anthropic managed), is added later. The account now has a new Claude Platform organization to link to yours. Before connecting it, go through the check for reasons to wait, as for a first link, because you can't reverse the connection on your own. The operation that verifies the account once more and joins the two organizations is a refresh.